**What's the best way to give Claude Code a huge log: paste it in, or something else? I work in the VS Code terminal.**

Write the log to a file and ask Claude to read that file. For very large inputs, such as long logs or entire source files, this beats pasting for two reasons. The conversation transcript stays readable, and Claude can come back to the file by its path in later turns.

Your setup adds a third reason. The VS Code integrated terminal can drop characters from very large pastes before they ever reach Claude Code, so Claude might receive an incomplete log. A prompt like "Read `build.log` and find the first failure" avoids the paste altogether.